**Showing live output and keeping the complete message in C#**

*My console app prints Claude's text as it streams, which looks great. But afterwards I also want the whole message so I can check usage and why it stopped. Can the Claude API C# SDK give me both from one request?*

Yes. Collect the events while you read them. A `MessageContentAggregator` is the helper from which you get the final `Message`. Create one, pass it to `.CollectAsync(aggregator)` on the stream, and call `aggregator.Message()` once the loop has finished:

```csharp
var aggregator = new MessageContentAggregator();
await foreach (RawMessageStreamEvent streamEvent in client.Messages.CreateStreaming(parameters).CollectAsync(aggregator))
{
    if (streamEvent.TryPickContentBlockDelta(out var delta) &&
        delta.Delta.TryPickText(out var text))
    {
        Console.Write(text.Text);
    }
}
Message message = aggregator.Message();
```

Here `parameters` is your `MessageCreateParams`. The resulting `message` carries content, tool inputs, stop reason and usage.